Every rival's homepage seems to say "save time and grow faster," and Diego, a sales enablement lead at a scheduling-software company, cannot tell which claims have substance. The competitive-brief skill (`/competitive-brief`) in Anthropic's marketing plugin, from the knowledge-work-plugins repository, includes a Value Proposition Comparison framework that breaks each pitch into four parts, documented for every competitor:

- **Promise** is what they promise the customer will achieve.
- **Evidence** is how they prove the promise, such as data, testimonials or demos.
- **Mechanism** is how their product delivers on the promise, the "how it works."
- **Uniqueness** is what they claim only they can do.

With the same four entries filled in for each company, Diego can compare like with like. Two rivals with matching promises may differ in the proof they offer or in what they claim as theirs alone.